**Reply to a forum question: "My users lose signal mid-answer, and the next turn fails"**

You're streaming through message threads, the beta Messages API feature (header `message-threads-2026-08-12`) in which the server holds the conversation and each continue request sends only new messages plus the previous response `id`. Two separate things can go wrong on a shaky connection.

The first is timing. The `id` shows up early, in the `message_start` event, and it is tempting to use it at once. Hold it until `message_stop` arrives. A continue request that goes out before then can return a 404, because a response that is still being generated is one of the causes of `thread_not_found`.

The second is the drop itself. When the stream of a continue request ends without `message_stop`, send that identical continue request again. If the answer is `thread_already_continued` or `thread_continue_in_flight`, stop retrying and send the whole conversation in a new request with `"thread": {"type": "create"}`. The retry can be rejected because your connection may have broken while the server was still generating, or after it had already saved the response. Replaying your exact copy is safe. One exception applies: after a dropped stream with a strict tool or a JSON output format, don't continue the thread, and start a new one instead. The SDK thread helper won't resend the continue request after a dropped stream.

Finally, look inside each 404 before acting on it. A request that names a model that doesn't exist gets a 404 too, so replay only when `error.details.error_code` is `thread_not_found`. That error won't tell you which of its causes you hit.